**Why does `oauth_exchange` need two URLs? I expected to give self-hosted Claude Managed Agents just our token endpoint.**

Getting a gateway token takes two steps, and each step has its own sub-block. The `assertion` block (`url` and `auth`) points to an HTTP callback that you build. That callback returns an assertion, a signed statement that is usually a JSON Web Token (JWT). The `exchange` block (`token_url` and `grant_type`) points to your OAuth token endpoint, where the server trades the assertion for the access token that it sends to the model gateway.

```yaml
inference:
  credentials:
    supplier: oauth_exchange
    assertion:
      url: "https://app.example.com/assertion"
      auth: { type: mtls, cert_file: /etc/callback/client.pem, key_file: /etc/callback/client.key }
    exchange:
      token_url: "https://login.example.com/oauth2/token"
      grant_type: "urn:ietf:params:oauth:grant-type:jwt-bearer"
```

So the first URL is your service, and the second is your OAuth endpoint.